Tomás runs a nightly shell script that calls a tool on an MCP server. Sometimes the server stops to ask for approval, and nobody is at a keyboard to reply. He has been planning to wrap the script in a fake terminal.

The experimental `mcpdo` client, part of the `@modelcontextprotocol/inspector` package, handles this case itself. A server's mid-call question is called an elicitation. When `mcpdo` runs from a script or agent, meaning `--format json` is set or there is no TTY, the command returns `elicitationPending` with an `elicitationId`. The call stays parked on the background daemon that holds the connection, and Tomás can answer it from any shell:

```bash
mcpdo elicitation/respond <elicitationId> approved:=true
```

He should have the script surface the ID promptly, because a parked elicitation is cancelled after 10 minutes, and other calls on that connection are refused until it is answered.